**Q: I'm drafting a slide that puts Anthropic's cost-optimization Chartography results next to other published Chartography scores. Is that a fair chart?**

No. Those scores compare only with each other. Anthropic ran Surge AI's complete 100-question Chartography set with its own implementation in the standard Claude Managed Agents cloud sandbox. Claude Sonnet 4.6 did the grading in place of the benchmark's reference judge, and the models had tools, so the numbers don't line up with the published leaderboard.

The Chartography results in the Claude Opus 5.5 system card are off limits for the slide too, since they use a different grader and run at `max` effort. Even among Anthropic's Managed Agents configurations, treat small gaps cautiously: runs of the same configuration differed by up to 10 points.